"Owned or pinned" describes parts of a Claude API application that appear to be under someone's control or fixed by agreement, such as a prompt someone owns or a model pinned by contract. The `/claude-api latency-optimize` workflow leaves these as they are by default. It names them alongside the first change it proposes, so the user can see what was treated as untouchable.